Until now, a pottery studio's glaze advisor has glued the handout and the member's question into one long string. The developer wants answers that point back to the handout and isn't sure how to lay out the request.

Anthropic's example requests for the Claude API's citations feature follow one layout for both plain text and PDF. A single user message holds a `content` list with the `document` block first and a `text` block with the question after it. In Python with `claude-opus-5-6`:

```python
import anthropic

client = anthropic.Anthropic()
response = client.messages.create(
    model="claude-opus-5-6",
    max_tokens=1024,
    messages=[{"role": "user", "content": [
        {
            "type": "document",
            "source": {
                "type": "text",
                "media_type": "text/plain",
                "data": "Stir the glaze well. Apply two thin coats.",
            },
            "citations": {"enabled": True},
        },
        {"type": "text", "text": "Summarize this document."},
    ]}],
)
```

For a PDF handout, the `source` object changes and the two blocks keep the same arrangement.